**What rules does the `/ai-inventory` skill hold Claude to? I'm looking at the ai-governance-legal plugin and want the short version.**

The `/ai-inventory` skill, part of the ai-governance-legal plugin in Anthropic's claude-for-legal GitHub repository, keeps a per-system inventory under the EU AI Act, recording each AI system's role and risk tier. It sets four guardrails. The first is never to classify silently, so the classification walk-through stays visible. The second is to keep the `[verify]` tags in outputs. The third is to flag substantial modification by prompting the user to re-run `/ai-inventory classify`, since modification can change role. The fourth is not to declare obligations from a table: Claude analyzes them in conversation and routes anything needing a formal record to `/aia-generation`.